A machine that is still down, with a diagnosed cause no technician has confirmed and no safety trigger found, has a specific encoding in the claude-for-manufacturing plugin. Both `ended_at` and `duration_minutes` are null, `source_system` is `breakdown_diagnosis`, and the remaining state looks like this:

```yaml
safety_flagged: false
safety_reason: "none of the safety triggers shown"
diagnosis_state: advisory
technician_step: pending
```

These values come from a sample YAML record of a diagnosed spindle failure with the technician still at work, which serves as the worked example of the plugin's downtime record contract.